**Whose permissions apply to a message from another Claude Desktop session**

Suppose one Code tab session in Claude Desktop tells the payments session that the schema changed. Whatever Claude does in response is governed by the payments session's own permission settings, since it is the receiver. The text also arrives marked with its origin: as a safety behavior across sessions, Claude Code quotes the message and attributes it to the sender.